Before placing any `cache_control` marker in an existing Claude API application, three questions need answers. Which inputs feed `system`, `tools` and `messages`, and where are those built? How stable is each input? Does the rendered prompt put the inputs in order of stability? Only then do breakpoints go in, at the boundaries where stability changes. A final audit looks for silent invalidators that quietly break the cache. Tracing, classifying, checking order, placing breakpoints and auditing make up the five-step workflow for optimizing prompt caching.